**`has_next_page()`, `next_page_info()` and `get_next_page()` (Anthropic Python SDK)**

These three methods belong to the page object that a Claude API list call returns in the Anthropic Python SDK. `.has_next_page()` tells whether another page exists, `.next_page_info()` gives the details used to fetch it, and `.get_next_page()` fetches it. With the async client, put `await` before both the list call and `get_next_page()`.

```python
from anthropic import Anthropic

client = Anthropic()

first_page = client.messages.batches.list(limit=20)
if first_page.has_next_page():
    print(first_page.next_page_info())
    next_page = first_page.get_next_page()
    print(len(next_page.data))
```